`client.Messages.New` in the Anthropic Go SDK sends a Messages request to the Claude API and returns a message and an error. Its arguments are a context and an `anthropic.MessageNewParams` struct. A first call fills in `Model` with `anthropic.ModelClaudeOpus5_6`, `MaxTokens` with 1000, and `Messages` with a slice holding one user message. The code tests `err` before it uses `message`.

```go
client := anthropic.NewClient()

message, err := client.Messages.New(context.Background(), anthropic.MessageNewParams{
	Model:     anthropic.ModelClaudeOpus5_6,
	MaxTokens: 1000,
	Messages: []anthropic.MessageParam{
		anthropic.NewUserMessage(anthropic.NewTextBlock("What should I search for to find the latest developments in renewable energy?")),
	},
})
if err != nil {
	log.Fatal(err)
}
```